**Q: I've run unattended jobs before, and my worry is silent failure. If the Daily Brief quickstart can't read one of its sources, I assume it just looks like nothing happened that day?**

No. Managed Agents: Daily Brief, the scheduled Slack and GitHub summarizer in Anthropic's claude-quickstarts repository, reports a source that could not be read as unreadable rather than as a quiet day. That behavior is one of three ways its run steps are designed to fail well unattended. The other two are per-source bookmarks and a ledger that guards against repeats. The agent's memory is also divided between two memory stores with different access: a read-only store for preferences sits next to a read-write store for state.